**Square in the year-end mode of tax-season-organizer**

According to the tax-season-organizer skill in Anthropic's Small Business plugin, Square contributes nothing to the 1099-NEC list of contractor payees built in year-end mode. The Square connector exposes no payments to external parties. Its payouts go to the business's own bank, and contractor pay lives in Square Payroll, which the connector does not reach. The skill instructs Claude to state this, naming Square, in the Sources section of its output rather than leaving Square out silently.